A DevOps administrator has Claude Code running inside the company's continuous integration pipeline, where jobs fire with nobody in the loop. No one watches the messages scroll by, and his current check is seeing that the job reached its end. He wants firmer evidence of how each run went.

Headless Claude Code runs should be verified by their JSON result and their exit code, so he should check both for every such job. Since no one saw what happened, the run has to be reconstructed after the fact, and it needs a real check rather than a quick glance.

The result and exit code are one part of that check. He should also read the diff himself, turn the tests into a hook that gates the turn, and get a cold second opinion on anything that matters.